Pub-quiz hosts use an app that settles disputed answers while the room waits, and the company pays extra for quicker replies. The developer is about to change only the model name and wants to be sure that the quickness survives.

It won't unless she asks for it. In Claude Managed Agents (beta), an update to a new model replaces the agent's entire `model` value. That value should be an object holding the new model's ID plus every setting she has chosen. Fast mode, the premium-priced option, continues only if the object sets `speed` to `"fast"` and the new model supports it. Omitted, `speed` becomes `"standard"`. If the new model doesn't support a setting that she sends, the API returns a 400 error and leaves the agent unchanged.

Her revised system prompt goes in that same update. So does any change to the advisor, the second model that an agent consults.